The modelcontextprotocol/ext-apps repository on GitHub includes ready-to-run examples of MCP Apps, the interactive HTML interfaces that Model Context Protocol (MCP) servers return to a chat. Its 3D and visualization examples are `map-server` (CesiumJS globe), `threejs-server` (Three.js scenes) and `shadertoy-server` (shader effects). Its data exploration examples are `cohort-heatmap-server`, `customer-segmentation-server` and `wiki-explorer-server`. Its business application examples are `scenario-modeler-server` and `budget-allocator-server`.